**Does reclassifying MCP validation errors change the protocol?**

Reporting a failed tool argument check in a result with `isError: true`, instead of as a JSON-RPC error, leaves the structure of the Model Context Protocol (MCP) unaltered. It settles behavior that had been ambiguous, since earlier guidance split "invalid arguments" and "invalid input data" between Protocol Errors and Tool Execution Errors. Those two points are among the grounds on which SEP-1303, titled "Input Validation Errors as Tool Execution Errors", calls itself backwards compatible. Created 2025-08-05 and now Final, the proposal defers to the current MCP specification for authoritative requirements.